**Q: When Claude first reads a ticket with the ticket-triage skill from Anthropic's customer-support plugin, what is it told to look for? I'm curious whether the customer's tone counts for anything.**

Tone is one of five things that the skill's first step, parsing the issue, tells Claude to extract. The core problem is what the customer is actually experiencing. Symptoms are the specific behavior or error they see. Customer context covers who they are, along with any available account details, plan level or history. Urgency signals are whether the customer is blocked, whether this is production, and how many users are affected. Emotional state is the fifth item, and the skill lists frustrated, confused, matter-of-fact and escalating as the possibilities.